**Worked example: preparing outreach with the Vibe Prospecting plugin in Claude**

Consider a sales representative who wants to contact a set of companies and has added Vibe Prospecting, a Claude marketplace plugin that puts B2B (business-to-business) data into the chat. The plugin's stated purposes are building lead lists, researching companies and personalizing outreach, and the representative's task touches all three.

*Step 1: build the list.* The representative starts by looking for qualified leads, which is one of the four uses that the Vibe Prospecting listing names. The result is a lead list, a set of potential customers to approach.

*Step 2: research each prospect.* Vibe Prospecting allows a search on any company or professional. For a company, the representative might look at growth signals, tech stack details, business events and website changes. For a person, roles, emails and phone numbers are of more direct use. All seven kinds of information appear in the listing.

*Step 3: write the message.* Creating personalized outreach is another of the named uses. The representative can draw on the researched details, such as a business event or a change to the company's website, when drafting a message to a particular prospect.

Each of these steps happens directly within the chat, according to the listing. The fourth named use, identifying talent, does not come up in this example. It would suit someone searching for professionals to hire, who could run the same kind of search on individuals.